**The script in my Agent Skill prints "Error: invalid input" when the arguments are bad. Isn't that enough? It does report the failure.**

It reports the failure but wastes a turn. When an agent gets an error from an Agent Skill script, the wording of that message directly shapes its next attempt, and an opaque "Error: invalid input" doesn't tell it what to change. A helpful message covers three things: what went wrong, what was expected and what to try. For a script whose `--format` flag was given an unsupported value, print something like this:

```
Error: --format must be one of: json, csv, table.
       Received: "xml"
```

Here the agent sees which flag failed, the value it passed, and the three values that it can choose from on the retry.